Yusuf wants large search results from an MCP (Model Context Protocol) tool to reach his Claude Agent SDK agent directly instead of being written to a file. He raises the token ceiling, yet a 70,000-character text result still ends up in a file.

Two limits apply. The first is 25,000 tokens for a successful result with no image content, and the `MAX_MCP_OUTPUT_TOKENS` environment variable changes it:

```bash
export MAX_MCP_OUTPUT_TOKENS=50000
```

The second is measured in characters. A successful text result longer than 50,000 characters is saved to a file regardless of the token limit, unless the tool declares the `anthropic/maxResultSizeChars` annotation. Yusuf's result is over that threshold, so the environment variable alone can't keep it inline. The annotation is declared on the server's side, so the tool has to carry it. Otherwise his agent reads the saved file in portions.